`No tabs available` is the text Claude gets when it asks for the tab inventory and your application reports an empty `tabs` array in its `browser_state` block. With tabs open, the Claude API writes `Available tabs:` and follows it with a two-space-indented line per tab, each shaped like `• tab_id tab-2: "Pricing" (https://example.com/pricing)`. The marker `(current)` is appended to the active tab's line and to no other. Both outputs belong to `list_tabs`, a member of the browser use tool (`browser_toolset_20260801`).